**I've been a controller for years, and I assumed Anthropic pitches Claude Cowork as making the judgment calls for a finance team. Is that how the finance webinar frames it?**

No, the framing runs the other way. In the on-demand webinar "How finance teams use Claude Cowork", Anthropic places Claude Cowork at an earlier point in the finance workflow: it handles first-pass narrative and supporting schedules. The stated purpose is that the team's time goes to "the judgment calls that actually need a human." In Anthropic's description, then, Cowork produces the first draft of the narrative and the schedules that support it, and the finance staff keep the decisions that require human judgment.